After a board meeting held over Zoom, Tomás, who maintains his nonprofit's scripts, is asked to find what was recorded in that one meeting. He has no interest in everything the host has ever recorded.

The Zoom plugin in Anthropic's knowledge-work-plugins GitHub repository has a REST API recordings reference that gives a request for this case. It gets the cloud recordings of a specific Zoom meeting:

```bash
GET /meetings/{meetingId}/recordings
```

Tomás replaces `{meetingId}` with the identifier of the board meeting. This request is addressed by meeting, whereas `GET /users/{userId}/recordings` is addressed by user and lists that user's recordings, so the meeting path is the one that matches his question. The reference names `recording:read` as the scope for viewing recordings.